**Offboarding checklist for a cloud-hosted setup**

A warehouse-robotics firm reaches Claude through a cloud platform for its fault-report summarizer. An engineer is moving to the hardware team, and the developer handling the change wants to remove his ability to use Claude. She starts looking for a Claude member list to take him off.

On a cloud platform, the place to look is the cloud account. Its access controls, such as identity and access management (IAM), determine who can use Claude. Changing the engineer's access therefore means changing what those controls allow him.

She updates the checklist so that granting and removing Claude access are both steps carried out in the cloud account's IAM. For the details of her particular platform, she opens that platform's page, which is listed under "Claude API versus cloud platforms" in the Claude API overview.